Devon owns a bike repair shop and watched a video of someone closing their books with Claude. The demonstration ran in Cowork, and when he opened Claude he found nothing by that name. He assumed the workflows were out of reach and went back to his spreadsheet.

He can still run them. The workflows of the Claude for Small Business plugin can run in Cowork, but anyone who doesn't see Cowork can start a new conversation in Claude and follow the same steps. The plugin has to be installed and set up first. Devon then opens a new conversation and types his request, for example asking Claude to reconcile his QuickBooks transactions against PayPal settlements, which starts the /close-month skill. The Monday brief (/monday-brief) and payroll planning (/plan-payroll) workflows start the same way.